To find out who belongs to a particular Workspace through the Claude API, send a GET request to that Workspace's `members` path under `/v1/organizations/workspaces/`:

```
GET /v1/organizations/workspaces/{workspace_id}/members
```

Each call covers exactly one Workspace, the one whose ID appears in the URL, and the answer is a paginated list of WorkspaceMember objects. This operation is named List Workspace Members.